Study streaks of more than 240 days were kept up by some students on one education platform built with Claude. In Anthropic's case study, that level of engagement is put down to spaced repetition and interactive learning. The company's CEO, Esan Durrani, cautioned that engagement alone is not the aim and that "actual learning" is. The platform he leads is StudyFetch.